**Decision guide: where to look up a Claude Sonnet 5.5 question**

Claude Sonnet 5.5 is a legacy Sonnet model that is still available on Claude Platform. Match your question to one of the cases below.

*You want to read the prompt that the model uses in Anthropic's own apps.* Go to the release notes. The entry at https://platform.claude.com/docs/en/release-notes/system-prompts/claude-sonnet-5-5 publishes the system prompt used by Claude Sonnet 5.5 on claude.ai and the Claude apps.

*A colleague asks how the model was evaluated for safety.* Send the system card, found at https://www.anthropic.com/document/claude-sonnet-5-5-system-card. That document sets out the safety evaluations for Claude Sonnet 5.5 along with the deployment decisions. The published system prompt is the wrong link for this request.

*You are estimating the bill for a workload that uses batches or cached prompts.* The base rates of $2 for input and $10 for output per million tokens are only part of the calculation. The Pricing page, https://platform.claude.com/docs/en/about-claude/pricing, carries the full list, including the batch discounts and the prompt caching rates. On Claude Sonnet 5.5, for example, a 5-minute cache write costs $2.50 per million tokens and a 1-hour cache write costs $4.

*You are unsure what an alias or a pinned snapshot is, or how either relates to an ID such as `claude-sonnet-5-5`.* The explanation is on the page titled "Model IDs and versioning", at https://platform.claude.com/docs/en/about-claude/models/model-ids-and-versions, which covers all three concepts.

The first two links apply to Claude Sonnet 5.5 alone. The last two are general Claude Platform references.